**Coming from platform engineering, I'd design one general Agent Skill per department on day one and avoid sprawl. Is that the recommended approach?**

The recommended order is the reverse. Encourage teams to begin with narrow, workflow-specific Skills rather than broad, multipurpose ones: a Skill for code review and another for incident response, for example, instead of a single engineering Skill. Consolidation comes later. As patterns emerge across the organization, bring related Skills together into role-based bundles, which group Skills by organizational role so each user's active set stays focused. Evaluations decide the timing of any merge: a broader Skill replaces narrow ones only when it's confirmed to perform equivalently.